**Q: I've overridden `onRecording2MP4Done()` in my Zoom Meeting SDK listener on Windows so I can pick up the finished file. Does it need any setup besides registering the listener?**

It does. `onRecording2MP4Done()`, the callback for completed MP4 conversion of a local recording, requires `EnableLocalRecordingConvertProgressBarDialog(false)`. Timing is part of the requirement: the call has to be made before the meeting starts. The Zoom plugin's local-recording guide in Anthropic's knowledge-work-plugins repository includes this among its common pitfalls. It matters to any app that needs the recording's location, since the exact file path is delivered through `onRecording2MP4Done()`.